`tool_choice` can be changed in a Claude API conversation without invalidating thinking blocks, and so can the effort level. This holds even when the change invalidates the prompt cache. The parameter's name varies by SDK: Java and PHP use `toolChoice`, while C# and Go use `ToolChoice`. By contrast, editing the tools on models with preserved thinking invalidates later thinking blocks.